The "Notable" flag in S&P Global's funding-digest skill, part of its partner-built plugin in the anthropics/financial-services repository, marks funding rounds that deserve attention on the digest slide. Claude is told to apply it in six cases: rounds of $100M or more; down rounds, where the pricing trend is down; new unicorns, where post-money valuation crosses $1B; significant valuation jumps, where post-money is at least 2x the last known valuation; repeat raisers, meaning the same company raising again within 6 months; and unusually large investor syndicates.